Reading a freshly created key policy, a developer on a plumber-dispatch assistant searches for Anthropic's name and finds nothing. He suspects a broken deployment and starts drafting a statement to add it.

The policy is as intended. For customer-owned storage on Amazon S3, part of Enterprise Frontier Safeguards (EFS, in beta), the setup file creates a KMS key whose policy names neither Anthropic nor the IAM roles. It's a single-region key with rotation on, administered by your account.

This key is the bucket's default encryption key, so it encrypts what Anthropic writes there. The bucket refers to it by key ARN and has S3 Bucket Key on. It's separate from the customer-managed key that you attach to a workspace.